During a Zoom API outage, Kwame, the on-call reliability engineer at a webinar agency, watches his service keep sending requests that all fail. He wants it to pause by itself for a while.

A circuit breaker does this: after repeated failures it blocks calls for a cool-down period. The Zoom plugin's distributed meeting fallback reference (`anthropics/knowledge-work-plugins`) gives a `CircuitBreaker` class whose defaults are a `threshold` of 5 failures and a `coolDownMs` of 15,000 ms.

```ts
export class CircuitBreaker {
  private failures = 0;
  private openUntil = 0;

  constructor(private threshold = 5, private coolDownMs = 15_000) {}

  canCall() {
    return Date.now() > this.openUntil;
  }

  recordSuccess() {
    this.failures = 0;
  }

  recordFailure() {
    this.failures += 1;
    if (this.failures >= this.threshold) {
      this.openUntil = Date.now() + this.coolDownMs;
    }
  }
}
```

`recordFailure()` adds one to the count and, on reaching the threshold, sets `openUntil` to now plus the cool-down. `canCall()` is true only once `openUntil` has passed. `recordSuccess()` returns the count to 0. Kwame checks `canCall()` before each request and queues the work when it is false.